**Finding Microsoft 365, Chrome, Slack, and design usage in reports**

When a Claude Enterprise admin wants to see how much usage comes from Office add-ins, design work, the browser, or Slack, the data is already broken out by product. Analytics, the spend export, and the Analytics API each show separate entries for Claude for M365 (add-ins for Excel, PowerPoint, Word, and Outlook), Claude Design, Claude in Chrome, and Claude Tag, which is Claude in Slack. Claude Design and Claude Tag are in beta. All four draw on the organization's usage.